**Q: Our JWT middleware rejects the access tokens from the Claude Office add-in, and I notice `iss` has no `/v2.0` on the end. What did I miss in the Entra app?**

A: That issuer format marks a v1.0 access token, which Entra issues when the token version is left unset. The claude-for-msft-365-install plugin says that if your Entra app uses *Expose an API*, you must set this in the app's *Manifest* in Entra:

```json
"accessTokenAcceptedVersion": 2
```

Without it, tokens have an `iss` (issuer) lacking `/v2.0` and no `preferred_username` claim, and most JWT middleware rejects them by default. The setting is needed only when you configured *Expose an API*.